`403 Package registry is download-only` is all that Kenji sees when Claude tries to release his JavaScript library from a Cowork task. He starts checking his npm account for a permissions problem.

The 403 comes from Cowork. It is npm's short form of the message that a blocked publish command gets:

```text
Package registries are download-only inside Cowork: publishing, unpublishing and account changes are blocked. Run those commands in a terminal on your own computer.
```

Cowork treats `registry.npmjs.org`, `registry.yarnpkg.com` and `crates.io` as download-only, except when **Which sites to allow** is **Any website**, when **Domain allowlist** is **All domains**, or when the organization deploys Claude Desktop with its own model provider. Kenji lets Claude finish the changes in a folder connected to the task, reviews them in a terminal on his own computer, and runs the publish command there.